**How a Claude Meetings run ends, as recorded in the compliance activity feed**

The Claude API endpoint `GET /v1/compliance/activities` lists compliance activities for the authenticated tenant. Two activity types describe the close of a meeting attended by the Claude Meetings assistant, which joins as a separate participant and writes its notes to a Claude project.

The departure appears as a `meeting_assistant_updated` activity whose `action` is `ended`. Only with that action is `leave_cause` set, and it gives the reason the assistant left. Nine values exist: `asked_to_leave`, `meeting_ended`, `meeting_idle`, `notice_not_posted`, `participants_not_verified`, `removed_by_host`, `service_ended`, `stop_requested` and `unspecified`.

What happened to the notes afterward is a separate record, `meeting_notes_distributed` (the `MeetingNotesDistributed` object). Despite its name, it covers both notes that were distributed after the meeting and notes that could not be. The presence of the record therefore proves nothing about delivery. The `outcome` field settles that question with `sent`, `not_sent`, `failed` or `unspecified`.

Three more fields describe the distribution:

- `destination` says where the notes were sent: `email` or `unspecified`.
- `visibility` says who they were addressed to: `owner_only`, `recipients` or `unspecified`.
- `recipient_count` is the number of people the notes were sent to. It is optional and can be null.

Two identifiers tie the notes record to the rest of the meeting. `meeting_assistant_id` is the tagged ID of the assistant run that the notes came from, such as "mtas_01HX...". `claude_project_id` is the tagged ID of the Claude project that the notes are written to, such as "claude_proj_01HX...", and it is the same project that the meeting's other records name.